**Q: If I run ib-check-deck inside PowerPoint, it fixes the problems directly in my open deck, right?**

No. The `ib-check-deck` skill, part of the Pitch Agent plugin in Anthropic's anthropics/financial-services repository, is read-and-report only and makes no edits to the deck. It does work in two environments. In the PowerPoint add-in, Claude reads the live open deck, and in chat it reads an uploaded `.pptx` file. The skill tells Claude to identify which of the two it is in before starting. Since nothing is changed in either place, the review workflow is identical in both, and what you get back is a report of findings rather than a revised presentation.